A newsroom developer has a tool through which Claude saves long article drafts. Editors want to watch the draft arrive piece by piece instead of waiting for the whole input to be assembled.

On a custom tool in the Claude beta Messages API, `eager_input_streaming` controls this and has three states. When it is `true`, input parameters stream incrementally as they are generated, and types are inferred on the fly rather than by buffering the full JSON output.

```json
{
  "name": "save_draft",
  "eager_input_streaming": true,
  "input_schema": {"type": "object"}
}
```

When it is `false`, streaming is disabled for that tool, even if the fine-grained-tool-streaming beta is active. When it is `null`, the default, the tool follows the default behavior based on beta headers. The developer sets `true` on the draft tool and can set `false` on any tool that should not stream.